**Cost that doesn't match one of a tag's values**

Even a member who tags every piece of work can have some cost reported with no tag value, so a chargeback process should plan for it. A report may also show a value that doesn't belong to the tag, recognizable because it begins with `anthropic:unknown`. Both cases apply to the Usage and Cost Analytics API's beta reports with chat and session tags, which eligible Claude Enterprise organizations use to count projects, chats and sessions by tag.